In Anthropic's employment-legal plugin, the termination-review skill sets a rule for what happens when any high-risk flag fires. A high-risk flag is a warning sign checked during review, such as a recent complaint or protected leave. Claude is told to escalate according to the table in the plugin's configuration file, `~/.claude/plugins/config/claude-for-legal/employment-legal/CLAUDE.md`, and not to proceed without sign-off. The timing is explicit: escalation happens before the termination proceeds. The skill's wording is "Not after. Before."